**Finding which policy produced a permission result in Managed Agents**

To learn which resolved `permission_policy` produced an `evaluated_permission` in the beta Claude Managed Agents API, a client reads a value with three known forms: `BetaManagedAgentsAgentToolEvaluationAlwaysAllow`, `BetaManagedAgentsAgentToolEvaluationAlwaysAsk` and `BetaManagedAgentsAgentToolEvaluationAuto`. Besides identifying the policy, the value under auto includes the judgement itself. Forms outside this list have to be tolerated by the client, as the union is declared open. This union type is called `BetaManagedAgentsAgentToolEvaluation`.